**Q: Our PHP backend onboards customers to Enterprise Frontier Safeguards. One key attachment came back with `key_profile_mismatch`. Is wiping the key and starting over allowed?**

Yes, under two conditions. On a platform that offers Enterprise Frontier Safeguards (EFS) to its customers, `key_profile_mismatch` can appear when you attach a customer's key. Start by reading the external key's `user_profile_id` field, which is `userProfileID` in PHP. Java calls it `userProfileId`, and C# and Go call it `UserProfileID`.

You can delete the external key and add the customer's key again when both of these hold:

- The field is wrong or missing.
- No workspace uses the key.

Confirm the second point before you delete anything, because this fix covers only a key that no workspace uses.